**Worked example: a chat assistant with slash commands and a turn cap (Python SDK)**

A team chat assistant built on the Claude Agent SDK relied on slash commands, an output style, `max_turns` (`maxTurns` in TypeScript) and a `PreToolUse` hook. In Claude Managed Agents (beta), Anthropic runs the agent loop, and all four become client code. Here `expand_slash_command`, `apply_style`, `allowed` and `run_tool` are the team's own functions, and the team chose to count each user message as one turn.

```python
turns = 0

def ask(session_id, raw_text):
    global turns
    if turns >= 20:
        return
    turns += 1
    text = expand_slash_command(raw_text)
    with client.beta.sessions.events.stream(session_id) as stream:
        client.beta.sessions.events.send(session_id, events=[{
            "type": "user.message",
            "content": [{"type": "text", "text": text}],
        }])
        for event in stream:
            match event.type:
                case "agent.message":
                    print(apply_style("".join(
                        b.text for b in event.content if b.type == "text")))
                case "agent.custom_tool_use":
                    result = run_tool(event) if allowed(event) else "Denied."
                    client.beta.sessions.events.send(session_id, events=[{
                        "type": "user.custom_tool_result",
                        "custom_tool_use_id": event.id,
                        "content": [{"type": "text", "text": result}],
                    }])
                case "session.status_idle":
                    if event.stop_reason and event.stop_reason.type == "end_turn":
                        break
```

Slash commands and output styles have two places to act: ahead of the outgoing `user.message` or after an incoming `agent.message`. The counter stands in for `max_turns`.

The hook became `allowed(event)`. That works because the client sees every `agent.custom_tool_use` event before it responds, and `PostToolUse` logic belongs in the same branch. The check covers custom tools only. Built-in tools run in the session sandbox, so reviewing each of their calls requires `permission_policy: always_ask`, with `user.tool_confirmation` events sent for calls that pause. With `auto`, the server evaluates the call, and one that it finds safe runs without the client seeing it.

Plan mode, had the assistant used it, would become two sessions: one that only plans and one that runs the plan.